`exception` and `truncated` were legacy values in Claude API responses. API version `2023-06-01` removed both of them. That version, which followed the initial `2023-01-01` release and is selected through the `anthropic-version` request header, also introduced a new format for streaming server-sent events (SSE), but the removal of these two values was listed as a separate change to responses.